To define an agent's configuration a single time and have the server store and version it, Claude Managed Agents (beta) offers `client.beta.agents.create(...)` in Python, also reachable as `POST /v1/agents` or `ant beta:agents create` on the CLI. The call takes over from something Claude Agent SDK code rebuilds on every run: the `ClaudeAgentOptions(...)` object in Python, or `options` in TypeScript.

```python
# Agent SDK: built per run
options = ClaudeAgentOptions(model="claude-opus-5-6")

# Managed Agents: created once
agent = client.beta.agents.create(name="weather-agent", model="claude-opus-5-6")
```